**Worked example: a team lead picks a course on multiplayer AI**

Dana leads an operations team. Everyone on it already asks AI for help with their tasks, and she wants the group to go further and work as a team of humans and agents. She has no engineering training. A colleague points her to "Building Effective Human Agent Teams (Beta)" on Claude Academy, and she checks it against three concerns.

**Concern 1: Is it meant for someone like her?** The course is aimed at team leads and innovators in organizations that already use AI in single-player mode, where AI acts as an assistant for tasks, and that want to move to multiplayer AI. Dana fits, and her lack of engineering training is no obstacle because the course requires no technical background.

**Concern 2: Will she see what the change looks like?** The course tracks a team making this same move from single-player to multiplayer AI. It shows the shift up close so that learners can lead it in their own organizations, which is the job Dana wants to do.

**Concern 3: What can she bring back to her team?** Two listed outcomes answer this. She will learn to identify the specific team norms that help multiplayer agents support a team effectively. She will also learn to apply the four principles of healthy human-agent teams:

1. Clear roles
2. A written north star
3. Gradual release
4. The right information access

All three concerns are covered, so Dana decides to take the course.